# How to trace missing Zoom Rivet webhook events

These steps follow "Rivet Common Issues", the troubleshooting guide in the `rivet-sdk` skill of the partner-built Zoom plugin in Anthropic's knowledge-work-plugins repository. They apply when `client.start()` succeeds but no event callbacks fire, which means that the webhooks are not reaching their handlers.

1. Open the endpoint URL configured in Marketplace and confirm that it points to the port of the correct module.
2. Look at the end of that URL. It needs the `/zoom/events` suffix.
3. Compare `webhooksSecretToken` with the app configuration. The two must match.
4. Confirm that the ngrok forward is active and that it is mapped to the receiver port.

If the application runs more than one Rivet module, and one module works while another fails silently, the guide treats that as a separate problem called a multi-module runtime conflict. It has three checks of its own:

1. Verify that no two modules share a port, since each one should have a unique port.
2. Verify that each event subscription targets the endpoint of the module that it is meant for.
3. Verify that no environment variable is accidentally shared with the wrong module.

Ports appear in both lists. In the webhook checks, the Marketplace endpoint URL has to point to the correct module port and the ngrok forward has to map to the receiver port. In the multi-module checks, the port assigned to each module has to be different from every other module's port.